**`CLAUDE_CODE_SCRIPT_CAPS` in Claude Code**

`CLAUDE_CODE_SCRIPT_CAPS` holds a JSON object that limits how many times specific scripts may be invoked in one Claude Code session, and it applies when `CLAUDE_CODE_SUBPROCESS_ENV_SCRUB` is set. Each key is a substring matched against the command text, and each value is an integer call limit. This value permits `deploy.sh` at most twice:

```json
{"deploy.sh": 2}
```

Because matching is by substring, a shell-expansion trick like `./scripts/deploy.sh $(evil)` still counts. Runtime fan-out through `xargs` or `find -exec` goes undetected, which makes this a defense-in-depth control.